**Question from someone writing an HTTP wrapper:** My generic client maps "update" to `PATCH` and expects deletes to come back empty. Will those defaults fit Claude Tag Bundle credentials?

**Answer:** Override both. In the Claude Tag API (beta, Claude Enterprise organizations only), changing an existing credential is a `POST` to that credential's own address, and the response is the credential as updated. Removing it is a `DELETE` to the identical address, and that response does have content: the deleted credential's ID, in a field named `bundle_credential_id`.

```
POST   https://api.anthropic.com/v1/organizations/claude_tag/bundles/{bundle_id}/credentials/{credential_id}
DELETE https://api.anthropic.com/v1/organizations/claude_tag/bundles/{bundle_id}/credentials/{credential_id}
```

SDKs rename that field: `bundleCredentialId` in Java, `bundleCredentialID` in PHP, and `BundleCredentialID` in C# and Go.